A crossword-construction tool makes two kinds of Messages API calls. Quick clue rewrites say nothing about reasoning, while full-grid checks give Claude Haiku 4.5 a set number of tokens to reason with. The developer wants to know what each does on Claude Haiku 5.5.

Both are affected. A Claude Haiku 5.5 request that omits `thinking` runs with adaptive thinking, so the clue rewrites get it with no setting, and their `max_tokens` limits and cost estimates deserve another look.

The grid checks send `thinking: {"type": "enabled", "budget_tokens": N}`, which returns a 400 error on Claude Haiku 5.5. The replacement is `{"type": "adaptive"}`, with no token budget:

```json
{
  "model": "claude-haiku-5-5",
  "max_tokens": 16000,
  "thinking": { "type": "adaptive" },
  "messages": [{ "role": "user", "content": "..." }]
}
```